`setup_template_version` is a read-only string attribute of the `anthropic_beta_external_storage` resource in the Anthropic Terraform provider. It gives the version of Anthropic's setup template whose IAM role names the storage was found to use at activation. The attribute is null if no version was recorded, as happens for storage that is not yet activated or not on S3.